**Briefing: what the Zoom plugin's "User Oauth Mysql" example contains**

The Zoom plugin for Claude is a partner-built plugin kept in Anthropic's `anthropics/knowledge-work-plugins` GitHub repository, under `partner-built/zoom-plugin`. Its README describes it as a plugin for planning, building, and debugging Zoom integrations, one that routes users into the right Zoom references without making them read the whole doc tree first.

One of the plugin's skills is named `oauth`, and that skill has an `examples` folder. Among the files there is `user-oauth-mysql.md`, titled "User Oauth Mysql". The title suggests a worked example, but the page holds no implementation: it has no code and no setup steps. It serves as a signpost and sends the reader to two places for implementation details.

The first destination is inside the same skill. The page gives the relative reference `../concepts/oauth-flows.md`, which resolves to the `concepts/oauth-flows.md` file of the `oauth` skill.

The second destination is Zoom's official sample code on GitHub. Four repositories are listed:

- https://github.com/zoom/oauth-sample-app
- https://github.com/zoom/server-to-server-oauth-token
- https://github.com/zoom/server-to-server-oauth-starter-api
- https://github.com/zoom/user-level-oauth-starter

The page presents these four together under the label "Official sample repositories". It does not rank them or describe what each one does. Although the file name refers to user OAuth, two of the four repositories carry "server-to-server" in their names, while the other two are `oauth-sample-app` and `user-level-oauth-starter`.